# Briefing: Where quote-build Sits in Chain 1

**Subject.** The quote-build skill in the Claude for Manufacturing plugin, and its place in Chain 1, the sequence that runs from RFQ to quote.

**Position.** The skill lists its chain position as the final step of Chain 1. It draws on two other skills, `customer-inquiry-intake` and `data-consolidate`. These are two independent inputs. One does not pipe its output through the other on the way to the quote.

**Shared dependency.** Cost history supports both the quote-build step and the intake's bid/no-bid decision. When the ERP is not connected, the two degrade together to comparables drawn from documents. The chain is expected to announce that degradation, not to hand over weaker output in silence.

**Design step.** Machine hours come from a four-rung ladder: current routing, closed-job actuals, the confirmed design and first principles. A line without a geometry estimate loses the third rung. In that case the skill has Claude report that the design step did not run, explain why, and run the ladder on the data that does exist. Within Chain 1 this happens after Gate 3, the point at step 8 where the estimator confirms the design, tolerance reading and operation list. No line in Chain 1 is priced without that confirmation or a recorded override.

**Measures.** The skill names three metrics: quote turnaround, hit rate and the unbid book.

**Status.** The plugin is a reference implementation, provided as is and not actively maintained.